**Reading an MCP extension's stage from its location**

To learn whether a Model Context Protocol (MCP) extension in an `ext-<area>` repository is Experimental, Beta or Stable, check which directory holds its specification. No other marker is required, the directory has to agree with the actual stage, and the same extension is never allowed in two stage directories. The specification itself can be a single file or a whole directory. SEP-3392, the Extension Lifecycle proposal created 2026-09-25, makes this location mandatory, with `experimental`, `beta` or `stable` as the stage:

```
specification/<stage>/<name>
```